An intern on a dental-office scheduling assistant ran Anthropic's comparison script untouched and proposed a production setting from the cheapest row. The script is an effort sweep, which sends one prompt to Claude at each effort level (the setting for how many tokens Claude spends on a response) and prints tokens and time. Its sample prompt has nothing to do with appointments:

```python
prompt = (
    "A team of 6 engineers runs a monolith with 40 deploys a "
    "week. Should they split it into microservices? Give a "
    "recommendation in under 200 words."
)
```

That Python string is meant to be replaced with real requests from the app, here rescheduling and reminder messages, because token counts depend on the prompt and the model. The intern should also read what Claude wrote at each level, since the printed counts and seconds do not show whether an answer is good enough.